`10.0.0.0/8`, `172.16.0.0/12`, and `192.168.0.0/16` are the only address ranges that an MCP tunnel proxy will dial with its default configuration. Together they make up the RFC1918 private space. MCP tunnels on Claude Platform (research preview) apply this limit on the hop from the proxy to your upstream MCP servers as protection against server-side request forgery (SSRF). The check is called upstream IP validation, and the `upstream.allowed_ips` setting changes which ranges pass it.